A developer who inherits an application built on an older Sonnet model will want to know whether it can keep running. If that model is Claude Sonnet 5, it can. The model remains available, and the earliest it could be retired is June 30, 2027, one year after its June 30, 2026 release. Claude Sonnet 5.6 is now the current Sonnet model and the suggested migration target. Claude Platform expresses the older model's position with the status Active (legacy).